**`thinking.type`, top-level effort and prompt caching (Claude API)**

`thinking.type` and the top-level effort setting are both part of the prompt that the Claude API caches. Changing either one can make previously cached content stop matching, which shows up as fewer cache hits. Keep both the same for the whole conversation. When effort has to change partway through, per-message effort makes that change while keeping the cache.